The workforce manager of a hotel booking call center wants a small script that adds, renames and retires the availability options his agents work with in Zoom Contact Center. He asks his one engineer which permissions the script needs.

The engineer finds the answer in the granular scopes reference of the Zoom plugin, a partner-built plugin in Anthropic's knowledge-work-plugins repository. Its Agent Statuses group names the resource `system_status`, and each operation on a single status has its own OAuth scope (the permission string an endpoint requires):

```
Get:    contact_center:read:system_status:admin
Create: contact_center:write:system_status:admin
Update: contact_center:update:system_status:admin
Delete: contact_center:delete:system_status:admin
```

Since the script creates, changes and removes statuses, it needs the write, update and delete scopes. Fetching one status adds the read scope. Listing all statuses is a separate endpoint with a separate scope.